"We keep guessing what to post next," says the owner of a neighborhood bakery. She wants to try different short videos, daily updates and swipeable posts on Instagram in a planned way, starting from what her account's numbers already show.

Planning of that kind is the job of instagram-content-experiments, one of nine read-only skills in the Instagram Insights – Automations.app plugin from the Claude marketplace. The listing says the skill plans experiments for three formats: Instagram Reels, Stories and carousels. It also says those experiments are grounded in Insights, Instagram's analytics for the account, which is the basis the owner is asking for in place of guesses.

The plugin is for professional accounts and is added with the "Add to Claude" button on its marketplace page. Its skills take their data from authorized exports or from whatever is already available in the user's host.